**Missing threads when I connect to a multiagent session**

*My Claude Managed Agents session has one agent delegating to several others. In `ant beta:sessions connect` I only seem to get one thread. Did I misconfigure something?*

That is how the terminal view works. For a multiagent session, `ant beta:sessions connect` (ant CLI 1.32.0 or later) follows the session's primary thread. That thread includes the messages passed between the agent the session runs and the agents it hands work to, so the delegation exchanges are visible there.

To follow every thread, use the browser viewer by adding `--web`:

```bash
ant beta:sessions connect sesn_011CZkZAtmR3yMPDzynEDxu7 --web
```

The browser viewer tracks all threads of a multiagent session, while the terminal stays on the primary one.